Priya leads a small backend team, and pull requests on her repository keep getting approved after a quick skim. She wants a review that looks at a change from several angles before it merges, but she has no extra reviewers to assign. The Claude plugin marketplace on claude.com lists a plugin called PR Review Toolkit for this job. It is a suite of six specialized agents built for thorough pull request reviews. A pull request, or PR, is a proposed code change waiting for review before it joins the main codebase. Each of the six agents handles its own part of the review. Priya can install the plugin from its marketplace listing and ask the agents to review her team's changes.